**The `X-Claude-User-Agent` header on Claude for M365 bootstrap calls**

`X-Claude-User-Agent` is a header on each call that Claude for M365 (the Claude Office add-ins on third-party platform deployments) makes to an organization's bootstrap endpoint. Its value starts with the name of the calling app: `claude-word`, `claude-excel`, `claude-powerpoint`, or `claude-outlook`. The endpoint can read that prefix and return a different `skills` array of admin-provisioned skills for each app, which helps stay within the limit of 200 kept skills.